On a Friday afternoon, a junior help desk technician named Rui wants a quick close on a ticket. A user's SSH remote session in Claude Desktop fails as Claude Code starts, and the card's details include what looks like a ready-made fix:

```text
Set sandbox.failIfUnavailable=false to allow unsandboxed execution
```

Rui should not follow that hint. The session failed because Claude Code requires a sandbox that isn't available on the host, and the hint switches the requirement off.

The right repair depends on the reason in the details. For `dependencies are missing` on a Linux host, Rui checks the host first, installs the sandbox dependencies, and has the user send a message in the session. For a Windows host, the user moves to a macOS or Linux host, since Claude Code reports no sandbox on Windows.